**Q: Our infrastructure won't let a single request stay open for an hour. Can I get Claude to break a long turn into shorter requests?**

Yes, shorten the server timeout. With Resumable Messages on the Claude API (beta, header `resumption-2026-10-08`), reaching the server timeout is one of the points where the API can pause an assistant turn and return a resumption token, which you send back to continue. If a request in your setup can't run for 60 minutes, a shorter server timeout makes the pause arrive earlier. Check your client too: if it limits the duration of a whole request, that limit should be at least as long as the server timeout, so the client waits for the response.